A reviewer flagged my pull request because the builder for Claude's memory tool has nothing between `builder()` and `build()`. They think I forgot a name or a type. Did I?

You didn't. In the Anthropic Java SDK, the memory tool is added to a request with one builder call that carries no settings:

```java
.addTool(MemoryTool20250818.builder().build())
```

`MemoryTool20250818` comes from `com.anthropic.models.messages`, and the feature is non-beta, so the request is sent with `client.messages()`. Your reviewer may be thinking of the regex tool search tool, `ToolSearchToolRegex20251119`, whose builder is given an explicit type constant. The memory tool's line is complete as shown above.